**My Claude Code mod shows a picture with `Image`, but inside tmux all I ever got was the alt text. Is tmux just unsupported?**

It works under certain conditions. Claude Code 2.1.310 (October 23, 2026) improved a mod's `Image` so that it draws inside tmux, where it had shown only its `alt` text. The tmux options `allow-passthrough` and `focus-events` both need to be on. The improvement covered kitty, Ghostty, and iTerm2 3.5+ with fullscreen rendering. If you still see only the `alt` text, check your Claude Code version, those two tmux options, your terminal and its version, and whether fullscreen rendering is in use.